Newsletters, launch emails, promotions and welcome emails are among the formats that one Claude marketplace plugin says it designs. Its listing does not tie it to a single sector: the stated users are creators, agencies, nonprofits and "teams in any industry." The plugin making these claims about its formats and audience is Email Design & Copy - Automations.app.